`token_type` is a grouping dimension on `GET /v1/organizations/analytics/cost` in Anthropic's Usage and Cost Analytics API. Each of its values is the name of the matching field in the `/v1/organizations/analytics/usage` response, so a cost row identifies the token count it corresponds to. This makes it possible to derive a separate effective Claude API rate for each kind of token, and it shows the cache split in money terms. The dimension is requested on the cost read:

```
GET /v1/organizations/analytics/cost?group_by[]=token_type
```